**Same request body, different first block**

Send a plain Messages API request with just a model, an output limit and a user message. On Claude Opus 4.7 no thinking happens, because that model, like Claude Opus 4.8, 4.6, 4.5 and 4.1, leaves thinking off until asked. Change the model to `claude-opus-5-6` and the reply can lead with content blocks that come before the answer text. These are `thinking` blocks, and they can show up on any call because Claude Opus 5.6 runs with thinking on at all times.